**PHP developer here. Which class do I use so the Claude SDK infers my tool's schema from the closure?**

The schema isn't inferred in PHP. `BetaRunnableTool` takes a run closure (the code that executes the tool) and wraps it around a JSON schema that you write yourself, so you supply the raw definition of the tool's inputs.

PHP is one of three situations in which a Claude API tool needs a hand-written schema. The other two are the manual approach to tool use, where you don't use the Tool Runner, and SDKs that lack tool runner support. Automatic generation belongs to the beta Tool Runner in Python, TypeScript, Java, Go, and Ruby, which read function signatures, Zod schemas, annotated classes, `jsonschema` struct tags, and `BaseTool` subclasses respectively.